A null cursor is the signal that a listing of Claude Tag Slack channels has reached its last page; on earlier pages the cursor is a string pointing to the next one. The channels themselves arrive newest first as `BetaClaudeTagSlackChannel` objects. In the response of the Claude API's beta endpoint `GET /v1/organizations/claude_tag/slack_channels`, the array of channels is named `data` and the cursor field is named `next_page`.